**`sshClientPath` (beta) on Windows in Claude Desktop**

`sshClientPath`, a beta key for third-party deployments of Claude Desktop, was changed on Windows in v3.6556.1 (2026-10-22). From that release it accepts Git for Windows' `ssh.exe`, or another OpenSSH at version 8.5 or newer located under Program Files. Two conditions apply. The key has to be set by device management or by the bootstrap server that device management names, and `sshTransport` has to be set to `system-openssh` the same way.